**Q: I'm new to the Claude platform. Which endpoint do I call to send Claude a conversation and get its reply?**

Use the Create a Message endpoint of the beta Messages API:

```
POST /v1/messages
```

You send it a structured list of input messages, and the model generates the next message in the conversation. The input messages can carry text content, image content, or both together, so a prompt that pairs a picture with a written question goes to the same endpoint as a text-only prompt. The HTTP method is `POST` and the path is `/v1/messages`.